The `stop_reason` on an on-demand compaction response (Claude API beta `compact-2026-09-04`) explains why a summary is missing. When no `compaction` block comes back, it takes one of five values:

- `max_tokens`: the summary was cut off.
- `model_context_window_exceeded`: there was no room for the summarization prompt.
- `refusal`
- `tool_use`
- `end_turn`: the call produced no text.